**Which endpoint should OpenAI SDK calls hit when the backend is Claude: `/v1/responses` or `/v1/chat/completions`?**

Chat Completions. Anthropic's OpenAI SDK compatibility layer, which lets an official OpenAI SDK call the Claude API, has no support for the Responses API (`POST /v1/responses`). Send your requests to `POST /v1/chat/completions`, which in the OpenAI Python SDK means `client.chat.completions.create`:

```python
import os

from openai import OpenAI

client = OpenAI(
    api_key=os.environ.get("ANTHROPIC_API_KEY"),
    base_url="https://api.anthropic.com/v1/",
)

response = client.chat.completions.create(
    model="claude-opus-5-6",
    messages=[{"role": "user", "content": "Name three sorting algorithms."}],
)

print(response.choices[0].message.content)
```

Any part of your code that was written against the Responses API has to be converted to Chat Completions before you can test it with Claude through this layer.